**Q: Someone told me the Vaisala Xweather plugin handles tropical storms both as they happen and from past records. True?**

That is correct. Vaisala Xweather, a plugin in the Claude marketplace, lists four tools for tropical weather. Two of them concern the present: `xweather_get_current_active_tropical_systems` is named for systems that are currently active, and `xweather_get_current_tropical_storms_near_location` is named for current storms near a location. A third, `xweather_get_tropical_cyclone_detail`, is named for detail on a tropical cyclone. The past is covered by `xweather_get_historical_tropical_cyclones`, which is also one of the plugin's three historical tools. The wording shifts between names, with "systems", "storms", "cyclone" and "cyclones" all appearing, so the exact identifiers are worth copying carefully.